**Q: We're porting a Claude client from PHP to Go. Any surprises with large output limits on calls that don't stream?**

One. The Go SDK gives an error when a non-streaming request has `MaxTokens` over 21,333. Your PHP code never saw that, because the PHP SDK doesn't refuse such requests for the models listed in Claude models. It raises nothing, and the request runs until its timeout. The C# and Java SDKs and the CLI behave like PHP.

Rust sides with Go: its SDK gives an error for `max_tokens` over 21,333 without streaming. The threshold is enforced by the SDKs rather than by the Claude API, so in Go the fix is to stream or to lower `MaxTokens`.